The assertion-classes reference of the clinical-note-extract skill, in the healthcare plugin of Anthropic's anthropics/healthcare repository, describes clinical findings on three independent axes: `presence`, `temporality` and `experiencer`. According to that reference, this model, known as the ConText orthogonal-axes model, is the output shape used by four other systems: cTAKES, MedSpaCy, Amazon Comprehend Medical and Google Healthcare NLP.